The `archive` method under `client.beta.sessions` archives a Claude Managed Agents session, and its sibling `delete` deletes one. Both belong to the beta namespace of Anthropic's Python SDK, and each identifies its target through the same keyword argument, `session_id`, whose value is a session ID starting with `sesn_`.

```python
# Archive a session
client.beta.sessions.archive(session_id="sesn_011CZxAbc123Def456")

# Delete a session
client.beta.sessions.delete(session_id="sesn_011CZxAbc123Def456")
```